**To make Claude pick up its reasoning where it stopped, I resent the history ending on its last thinking block. 400. Why?**

The Claude API doesn't accept a request that ends with a thinking block, and a 400 error is the response to that shape.

What fixes it is the position of the block. If `max_tokens` cut the thinking off partway, the truncated block is accepted as long as a `user` message comes after it. So keep the assistant message exactly as it was returned, cut-off block included, and append a new `user` message, for example one asking Claude to continue with the task. The request then ends on user content rather than on thinking.